A header is the usual home for the string `computer-use-2025-11-24`, which turns on the beta `computer_20251124` version of Claude's computer use tool. There is an exception for requests made with InvokeModel, the `bedrock-runtime` API on Amazon Bedrock: the string travels inside the JSON body there, as an element of an array, and not as a header. That array is named `anthropic_beta`.

```json
"anthropic_beta": ["computer-use-2025-11-24"]
```